**What gets settled before a TRES export starts**

Four things are confirmed before Claude starts a TRES Finance export. First is which report to run, which cannot be skipped. Second is the date range, which must be requested from the user if the report requires one and it is missing. Third is currency, taken as `"usd"` absent other instructions. Last, and only when the user wants analysis, is the analysis goal; without a stated one, the default is a general summary covering totals, top items and trends. These rules form the mandatory scope step of tres-report-create, a skill in the TRES Finance Claude Code plugin.